**Pricing: the full list, batch discounts included**

Claude Platform's Pricing page is the complete price list for Claude, and batch discounts are part of it. It is published at https://platform.claude.com/docs/en/about-claude/pricing. The batch discount is the reduction applied to Batch API requests, which are 50% off. For Claude Mythos 5.1, available only to organizations verified through Anthropic's verification programs, that 50% discount covers both input and output, against base prices of $10 per million input tokens and $50 per million output tokens.